**Changing a plugin marketplace's settings from a script: what credential and scope?**

You need an Enterprise Admin API key with the `write:plugins` scope. That scope is what permits creating, changing and deleting plugins, changing a plugin's installation settings, and changing a marketplace's settings through the Admin API's Plugins API. A Compliance Access Key gets only the read endpoints of that API, which it can call with `read:compliance_org_data` while the Compliance API is on. If your script currently uses a Compliance Access Key to list marketplaces, switch to the Enterprise Admin API key for the step that changes settings.